**I treat one Compliance API response as the whole time window. Which field tells me when that's wrong?**

Look at `has_more`. When a window-poll response from the Compliance API Activity Feed has `has_more: true`, the time window might hold more than one page of activities. One remedy is a smaller time window. The other is to page within the window by sending the response's `last_id` as `after_id`, repeating until `has_more` is `false`:

```bash
# LAST_ID is last_id from the previous response
curl --fail-with-body -sS -G \
  "https://api.anthropic.com/v1/compliance/activities" \
  -H "x-api-key: $ANTHROPIC_COMPLIANCE_ACCESS_KEY" \
  -H "anthropic-version: 2026-10-21" \
  --data-urlencode "created_at.gte=2026-04-20T07:00:00Z" \
  --data-urlencode "created_at.lt=2026-04-20T08:00:00Z" \
  --data-urlencode "limit=5000" \
  --data-urlencode "after_id=$LAST_ID"
```